Having added one rule for her whole company, Ingrid, a platform engineer at a shipping firm, begins deleting individual entries from her Claude Tag gateway sample config. One entry belongs to the test caller that the console uses when connecting the gateway, and she wonders whether it can go too.

It must stay. In anthropics/claude-tag-wif-gateway-sample, the reserved control agent of the connection check is never matched by an `organization_principals` entry, the mapping keyed by the organization's subject prefix. That way it cannot inherit the organization's services. Ingrid keeps its exact pin under `principals` in `config.yaml`; the **Connect a gateway** dialog shows it as the **Control subject**.

Outsiders are shut out by the same organization entry. A token for an agent in any other organization does not match the prefix and is rejected with 403, which is what the connection check's wrong-subject probe verifies.